Priya has built an Android banking-style demo app with a support chat shown inside a web view, and she wants to know which pieces of native glue code she has to write so that the chat page and her app can talk to each other. The Zoom plugin in Anthropic's knowledge-work-plugins repository, found at `partner-built/zoom-plugin`, has a file for this in its virtual-agent skill: `skills/virtual-agent/android/examples/js-bridge-patterns.md`. The plugin is a Claude plugin for planning, building and debugging Zoom integrations.

The Android example file covers three patterns. The first injects a native bridge into the web page. The second relays support handoffs from the page to Android code. The third governs URLs, meaning how links are opened. The first two are Kotlin functions that run JavaScript through `webView.loadUrl(js)`, and the third is a pair of short recommendations.